A user watching for a reply notices when the first visible output arrives. If a candidate Claude model spends time thinking ahead of that output, the user can wait longer than with a model that looks slower on paper. The measure that can mislead here is TTFT, or time to first token: a shorter TTFT does not offset the up-front thinking, so it should not be taken as the visible wait when comparing Claude API models.